Because a user can delete a scheduled task at any time, a transcript from one of its runs that is retrievable today may be gone tomorrow. The deletion takes the task's run sessions with it, and recovery through the Compliance API is not available. For a Claude Enterprise organization, the remedy is regularly scheduled export: fetch the transcripts you must keep from the remote session endpoints, the read-only family that returns cloud sessions, while those sessions still exist.